`CLAUDE_CODE_PRINT_BG_WAIT_CEILING_MS`, set to `0`, opts out of a cleanup that Claude Code 2.1.333 (November 30, 2026) introduced for SDK sessions. That release changed SDK sessions to end their background commands, monitors and wakeups when two conditions both hold: the host is gone, and no subagent is running.

```
CLAUDE_CODE_PRINT_BG_WAIT_CEILING_MS=0
```

The same change added `keep_alive` lines to stream-json output.